A Model Context Protocol (MCP) server on version 2026-07-28 can place several `elicitation/create` questions in the `inputRequests` field of one result, and matching keys tie each answer to its question. The client calls the tool again with its original `name` and `arguments` and files every answer under the key the server chose. For a question keyed `bookingConfirmation`, the entry reads:

```json
"bookingConfirmation": {
  "action": "accept",
  "content": {
    "confirmBooking": true,
    "seatPreference": "window",
    "roomType": "sea view",
    "travelInsurance": false
  }
}
```

The field of the retry's `params` that contains these keyed answers is `inputResponses`.